Before Claude can request a tool, the application has to tell it what the tool is called, what it does and which arguments it takes. Anthropic's "Build a tool-using agent" tutorial puts those three facts in `name`, `description` and `input_schema` (a JSON Schema object for the arguments). The definitions travel with the user's message in the first Claude API request, as the `tools` array. With the Python SDK:

```python
import anthropic

client = anthropic.Anthropic()

tools = [
    {
        "name": "create_calendar_event",
        "description": "Create a calendar event with attendees and optional recurrence.",
        "input_schema": {
            "type": "object",
            "properties": {
                "title": {"type": "string"},
                "start": {"type": "string", "format": "date-time"},
                "end": {"type": "string", "format": "date-time"},
            },
            "required": ["title", "start", "end"],
        },
    }
]

response = client.messages.create(
    model="claude-opus-5-6",
    max_tokens=1024,
    tools=tools,
    messages=[{"role": "user", "content": "Schedule a one-hour sync on March 30, 2026 at 10am."}],
)
```